Shrinking the suspect scope so that the number looks better is a failure mode that nonconformance reports in the claude-for-manufacturing plugin are built to prevent. Where traceability is incomplete, the scope grows instead, and the report explains why it grew. The wider figure may still be only a floor, with more work orders, lots or shipments possibly involved and no known upper bound. In that case the figure is printed with "at least" everywhere it appears, and the plugin's NCR contract has the report set `qty_suspect_is_minimum` to true.